**Migration checklist: Claude Haiku 4.5 to Claude Haiku 5.5 on API version `2023-06-01`**

Changing the model ID from `claude-haiku-4-5-20251001` to `claude-haiku-5-5` in a Claude API Messages request changes several rules around thinking, the reasoning Claude does in `thinking` blocks before it answers. Check each item before shipping.

- [ ] **Thinking text.** `thinking.display` decides which text a thinking block holds. Claude Haiku 4.5 defaults to `"summarized"`, as do Opus 4.6, Sonnet 4.6 and Opus 4.5. Claude Haiku 5.5 defaults to `"omitted"`, so its blocks arrive empty. Ask for summaries explicitly if the app reads them:

```json
{
  "model": "claude-haiku-5-5",
  "thinking": {"type": "adaptive", "display": "summarized"}
}
```

- [ ] **Prefill.** A prefill is a final `assistant` message in the request. On Claude Haiku 4.5 the API serves such a request with thinking off. Claude 4.6 and later models, Haiku 5.5 among them, and Claude Mythos Preview reject it, so remove it.
- [ ] **`temperature`.** Haiku 4.5 takes 0–1 without thinking and only 1 with thinking. Claude 4.7 and later models, which include Haiku 5.5, take only 1.
- [ ] **`top_p`.** The only value that Claude 4.7 and later models accept is 0.99. A value of 1 gets a 400 error, even though the field's description allows 0.99 or more.
- [ ] **`top_k`.** Haiku 4.5 accepts 0 or more while thinking is off. Haiku 5.5 accepts no value at all.
- [ ] **Output cap.** The maximum rises from 64K output tokens on Haiku 4.5 to 128K on Haiku 5.5. Update any constant that clamps `max_tokens` to the old figure. Claude Opus 4.5 is the other model limited to 64K.